Okta may turn down a workload's token request before Anthropic is ever involved in Claude API Workload Identity Federation. One known cause is a `client_credentials` call that names no scope granted to the service app. The remedy is on the Okta custom authorization server: make sure at least one scope exists that the app can request, and include it in the call. A name such as `anthropic.access` serves as that scope.